**Q: I remember reasoning being opt-in on the Claude Messages API. Do I still have to switch it on for each request?**

Generally you don't. Thinking, where Claude reasons through a problem before answering, is on by default in the Messages API. Some models have it off by default, and for those you turn it on by including the `thinking` field in the request.

A response leaves out the text of the thinking by default, so seeing no reasoning text doesn't mean that thinking is off. This Python SDK request sets the field explicitly on Claude Opus 5.6, to show where it goes:

```python
import anthropic

client = anthropic.Anthropic()

response = client.messages.create(
    model="claude-opus-5-6",
    max_tokens=16000,
    thinking={"type": "adaptive"},
    messages=[{"role": "user", "content": "Plan a migration from cron jobs to a queue."}],
)
```